**Create failed partway with the Anthropic Terraform provider. Can I just rerun apply?**

Look for the object first. After a server error, dropped connection or interrupted apply, it may exist without being in Terraform state. If you skip the import in that case, the next apply can either create a duplicate or fail.

When the object exists, bring it into state with an `import` block that names the resource address and the import ID. For a workspace:

```hcl
import {
  to = anthropic_workspace.research
  id = "wrkspc_01AbCdEf23GhIj"
}
```

The provider's reference page for each resource on the Terraform Registry shows its import ID. Run `terraform plan` to check the result, then `terraform apply` to complete the import.